Thinking that quiet conversations die, the developer of a knitting-pattern helper wrote code that opens a brand-new chat whenever a customer returns after counting stitches for a while.

That workaround isn't needed with self-hosted sandboxes in Claude Managed Agents (beta on the Claude API and Claude Platform on AWS). Once a session has been idle for the worker's idle limit, 60 seconds by default for the `ant` CLI worker and the SDK `EnvironmentWorker`, the worker finishes with it. The session itself remains open.

To resume, send the existing session a new event, such as the returning customer's user message. A worker then claims it, and it may be the same worker or a different one, so the app shouldn't count on getting the original. Whichever worker claims the session downloads the attached memory stores again.